While testing alone, Kwame shares his own screen and then pauses it. His app prints a message each time, yet the code meant to begin capturing never runs, and he suspects a bug.

His listener follows the Windows share capture example in the partner-built Zoom plugin (Anthropic's knowledge-work-plugins repository), and it is behaving as written. In that example for the Zoom Meeting SDK, `onSharingStatus` acts only on another participant's share. It calls the started callback with the user ID on `Sharing_Other_Share_Begin` and the stopped callback on `Sharing_Other_Share_End`. The statuses `Sharing_Self_Send_Begin`, `Sharing_Self_Send_End`, `Sharing_View_Other_Sharing`, `Sharing_Pause` and `Sharing_Resume` are only logged. The two cases that trigger callbacks look like this:

```cpp
case Sharing_Other_Share_Begin:
    std::cout << "User " << userId << " started sharing" << std::endl;
    if (m_onStarted) m_onStarted(userId);
    break;
case Sharing_Other_Share_End:
    std::cout << "User " << userId << " stopped sharing" << std::endl;
    if (m_onStopped) m_onStopped();
    break;
```